**A sign-in option that the organization key leaves open**

A DevOps lead at a software startup set up Claude Desktop with a managed profile that uses the Claude API for model requests. She added the company's organization restriction and assumed that every way of signing in was now limited. During a test, a developer still got through **Sign in with Claude Console** with an account from another organization.

That result is expected. The key she deployed, `forceLoginOrgUUID`, limits standard Claude Desktop sign-in to the listed Claude organization. When the managed profile selects the Claude API, however, `forceLoginOrgUUID` alone doesn't limit **Sign in with Claude Console**.

She should treat the two sign-in paths separately. The key covers standard Claude Desktop sign-in, while limiting Claude Console sign-in to the company's organizations is a separate configuration step for any profile that selects the Claude API.